An engineering-analytics dashboard at a software company charts how many chats each claude.ai project holds. For some projects in the company's Claude Enterprise organization, the developer is unsure what the number measures, and the busiest one sits at exactly 5,000.

Those projects belong to the new projects experience, which the Compliance API marks with `is_coordinated` set to `true`. Such a project holds remote sessions, in which Claude runs the work, instead of chats. Its `chats_count` field counts those sessions despite the field's name, and the count goes up to 5,000.

The dashboard should label the figure "sessions" whenever `is_coordinated` is `true` and present 5,000 as the ceiling of the count. To retrieve the conversations themselves, the developer lists the project's sessions.